**Finding a piece of agent code in commerce-agents**

Looking for `StorefrontBackend`, or for the shopping agent's types, config, prompt, tools, gates, enrichment or executor, leads to `shopping-agent/core/shopping_agent/` in the anthropics/commerce-agents repository. The matching pieces for the merchant role, together with `changes.py` and `analysis.py`, are found under `merchant-agent/core/merchant_agent/`. Anything that the shopping role and the merchant role have in common is kept apart from both, in `commerce-common/commerce_common/`.